**Two engineers talk through effort settings on Claude Fable 5.1**

Priya had copied her team's effort configuration from Claude Fable 5 to Claude Fable 5.1 and asked Tomas to approve it.

"The levels have the same names," she said. "We benchmarked them last time."

Tomas pointed out that the names carry over but the amounts don't. An effort level doesn't correspond to the same quantity of thinking from one model to another, so the Claude Fable 5 sweep had to be run again on Claude Fable 5.1.

"Is it worth the time?"

He thought so, because effort is the primary way to trade intelligence, latency, and cost on Claude Fable 5.1. He suggested starting from the default, `high`, and then scoring `low`, `medium`, `xhigh`, and `max` on the team's own evals.

Priya wanted to skip `low`. For cheap tasks they already planned to use a smaller model at a higher effort level.

"That's exactly where to include it," Tomas said. Claude Fable 5.1 at `low` is often competitive with Claude Opus and Claude Sonnet models on cost per task while scoring higher. "Often" isn't "always," which is why it goes into the comparison and the evals decide.

She then mentioned that in a trial at `max`, the agent had gone silent for minutes and finished with a message about only its last step. Tomas recognized the pattern. Compared with Claude Fable 5, Claude Fable 5.1 by default writes fewer user-facing updates in long tool-calling turns, and the effect grows with higher effort and longer tool chains. They added visible progress to the things the sweep would record.